Spot checks replaced near-total manual review of survey tagging at Pacific Community Ventures, and that change gave the team time for the analysis itself. The move came over the year preceding Anthropic's case study of the lender, as trust grew in how Claude labeled responses by sentiment, emotion and theme. Earlier, a data scientist had gone through almost all of it by hand. The tool involved is AIKKA, the lender's voice survey tool, which runs on Claude Opus via the API.